**Q: New to this. How hard are MCP server evaluation questions supposed to be, and how do I make them hard?**

The MCP Server Evaluation Guide in Anthropic's mcp-builder skill says the questions must be difficult and must require deep exploration. One technique it suggests is the multi-hop question, which splits into several sub-questions answered through sequential tool calls, with each step benefiting from information found earlier. Paging is another source of difficulty: a question may need the LLM to work through multiple pages of results. The guide also allows questions that require querying old data, 1-2 years out of date, to find niche information.